**Q: I run an MCP server that returns plain text. What kinds of jobs justify adding an interactive UI to it?**

MCP Apps, an extension to the Model Context Protocol that lets a server return interactive HTML interfaces rendered inside the chat, fit five kinds of use case. The first is exploring complex data, such as drilling into sales figures. The second is configuration with many options, such as a deployment setup. The third is viewing rich media like PDFs, 3D models or generated images. The fourth is real-time monitoring of metrics, logs or system status. The fifth is multi-step workflows such as approving expense reports. Host support varies by client, so check that your users' client renders MCP Apps.